Midway through the term, a professor overseeing eight students wants to know who is falling behind with clients, without reading every entry on every case.

The `--patterns` mode of `/client-comms-log`, in the legal-clinic plugin of Anthropic's claude-for-legal repository, scans a case's communications log for five concerns:

- **Unanswered communications:** the client called or emailed N times with no response entry.
- **Missed follow-up:** an action item has a follow-up due date and no later entry resolves it.
- **Language or accommodation issues:** the client's language is noted as non-English, so the scan checks whether outgoing communications were in that language.
- **Escalation:** the client's tone shifts toward frustrated or distressed across entries.
- **Gaps:** long stretches pass with no contact on an active case.

It is a supervision tool. Clinical professors who run `--patterns` across their cases see which students might need support.